Why would a one-line question consume so many tokens? That puzzles the developer of a seed-catalog maintenance agent, which lets `claude-opus-5-6` ask for shell commands through the Claude API.

The agent uses the bash tool (`bash_20250124`), which contributes tokens from three places:

1. **The tool definition.** It adds 325 input tokens on Claude 4.7 and later models, including `claude-opus-5-6`, and on Claude Mythos Preview. On Claude 4.6 and earlier models it adds 244.
2. **The tool use system prompt.** This per-model prompt applies whenever a request includes any tool, and it is separate from the bash definition.
3. **What comes back from the shell.** Command output on stdout and stderr, error messages and large file contents all consume additional tokens.

The third part changes with each command. When the agent prints a whole catalog file, the application can truncate that output before returning the `tool_result`.